An apparent comprehension problem in an upper-elementary reader can turn out to be a gap in reading fluency. Because that confusion is possible, grades 3–5 are singled out as the band where a below-level student's barrier is at greatest risk of being misidentified. The claim comes from `references/ela.md`, the English language arts pedagogy file loaded by the `k12-lesson-differentiation` skill in Anthropic's k12-teacher-skills repository.